Passing `--help` has different results in the two languages of Anthropic's Computer Toolset Quickstart. The Python script handles the flag on its own. The TypeScript script parses no options at all and sends `--help` on to the model. Otherwise, everything typed on the command line is the task the model is asked to carry out on the desktop, as in this TypeScript example:

```bash
npm run start -- "Open a terminal, run date, and tell me today's date and time zone"
```

That command starts `run.ts`, and the Python counterpart is `python run.py "<task>"`.